**Briefing: the Cost Report endpoint in the Claude API**

The Claude API reference on platform.claude.com includes a page titled Cost Report, filed under the beta API in the organization analytics group. It documents an operation named "Get Cost Over Time," which is requested with the HTTP method GET at this path:

```
GET /v1/organizations/analytics/cost_report
```

The operation reports cost. Its figures are expressed in USD (US dollars), and they are given over time across a date range.

Two labels affect how a developer should read this endpoint. The first is beta, which comes from the part of the API reference where Cost Report is listed. The second is Legacy, a tag that Anthropic's documentation places in square brackets at the very start of the operation's description. That description reads in full: "[Legacy] Get cost in USD over time across a date range."

Anyone who records this endpoint in internal notes should keep both labels next to the path, since each one is part of how Get Cost Over Time is presented. The reference page is located at https://platform.claude.com/docs/en/api/beta/organization/analytics/cost_report.